**Q: If I install several Claude Code plugins, am I stuck with all of them active all the time? I assumed they stay on once installed.**

That assumption is mistaken. Claude Code plugins, the installable bundles of slash commands, subagents, MCP (Model Context Protocol) servers, and hooks that Anthropic announced on October 9, 2025, are designed to toggle on and off as needed. Anthropic's guidance is to enable a plugin when you need its specific capabilities and disable it when you don't. The reason it gives for disabling unneeded plugins is to reduce system prompt context and complexity.